If a Claude Code session came from `claude -p` or the Agent SDK, or began with `/loop` as its first prompt, it won't be in the session picker and plain `claude --continue` will skip it. For a `-p` or SDK session, the session ID still works with `claude --resume <session-id>`. The form of continue that does take all three kinds into account is the non-interactive one:

```
claude -p --continue
```